ACH bank transfer delays the start of a self-serve Claude Enterprise plan. If the organization chooses ACH as its payment method, Anthropic doesn't activate the plan until it has received the payment, and that can take up to five business days. ACH here is push-based, meaning the organization initiates the transfer from its bank to Anthropic's virtual bank account number (VBAN). Self-serve is the Enterprise plan purchased online at claude.ai/create/enterprise.